An unreliable scoring function in a Claude API eval shows itself in two ways: it rejects answers that were right, or it scores an identical output differently across runs. Reading a few rejected outputs exposes the first, and mistakes in more than about a tenth of them call for a repair ahead of any full pass. Running one output through twice exposes the second, which adds to the model's own variance and needs measuring and reporting. These are the failure spot-check and the determinism check.